Tokenization is the first thing that happens to a Claude Code request once it reaches the server. The text is split into pieces, and each piece is mapped to an integer from a fixed vocabulary that the model was trained with. From that point the prompt is an array of integers, and the model never sees it as plain text. Lydia Hallie's July 7, 2026 article on claude.com illustrates this with `const` mapping to 1978 and `await` to 4293, IDs it marks as illustrative.